A craft brewery's purchasing agent checks supplier stock, compares quotes and drafts orders through repeated tool calls. To forecast a speed-up, its developer measured one call at two settings, then multiplied the saving by the usual number of calls per order. The real runs didn't match the forecast.

The setting was effort, which on the Claude API determines how many tokens the model spends on thinking, text and tool calls. The forecast assumed that the call count would hold still. In an agent loop, changing the effort level usually changes the number of calls too, on top of the tokens spent in each call. A per-call saving therefore can't be multiplied out into a per-task saving.

The developer should sweep effort levels on an eval, running whole purchasing tasks at each level, and read the time and quality from those complete runs.